**Can a hook stop compaction in Claude Code? How?**

A `PreCompact` hook can, since it runs before the compact operation begins. There are two ways to block. One is to exit with code 2; if the trigger was a manual `/compact`, the user sees what the hook wrote to stderr, which lets you explain the refusal. The other is to return JSON like this:

```json
{ "decision": "block" }
```

The `continue` and `systemMessage` fields won't help, because Claude Code discards them for this event. Take care when blocking automatic compaction: if it was recovering from a context-limit error the API already returned, the current request fails.